**Q: Is installing the Chrome extension the only way to let Claude Cowork use the web? I thought it was mandatory.**

There is a second option. Claude Cowork has a browser built into the Claude Desktop app, with nothing to install. It is rolling out gradually, so you may not have it yet.

The default depends on your history. People who already use Claude in Chrome, the extension that lets Claude act on websites in Google Chrome, keep it as their preferred browser for Cowork. For everyone else, Cowork uses the built-in browser by default. You can choose either one under Settings > Cowork > Preferred browser.